**Agency slugs listed in `reg-feed-watcher`**

The `reg-feed-watcher` skill in anthropics/claude-for-legal includes a reference of agency slugs, the identifiers used to query the Federal Register API:

| Regulator | API slug |
|---|---|
| FTC | `federal-trade-commission` |
| SEC | `securities-and-exchange-commission` |
| CFPB | `consumer-financial-protection-bureau` |
| DOL | `labor-department` |
| HHS | `health-and-human-services-department` |
| FCC | `federal-communications-commission` |

California's CPPA has no slug in the reference and is marked RSS only, at cppa.ca.gov/feed. For a regulator that is not listed, the skill says to check federalregister.gov/agencies for the correct slug or fall back to direct RSS.